**`status: "running"` results keep hitting 404 on a thread**

*Async tools plus Claude message threads. I replayed after `thread_not_found`, sent another result for the same long-running call, and got the 404 again. So my conversation is too big to store?*

Not necessarily. With async tools on a message thread (beta, header `message-threads-2026-08-12`), a `tool_result` block with `status: "running"`, or a later `tool_result` block for such a call, can make a continue request return `thread_not_found`. Such a block can bring the error back even on the request right after a replay, so a repeat doesn't always mean that the API failed to store the conversation.

To deliver those blocks, include them with the full conversation in a new create request, along with `system` and `tools`. A create request accepts every result that a request without `thread` accepts.